**I started in support last month. According to the /draft-response skill in Anthropic's customer-support plugin, when should I pull in my manager instead of handling things myself?**

The skill lists five situations for escalating to your manager. Three come from the customer: they threaten to cancel or significantly downsell, they request an exception to policy that you can't authorize, or they ask for direct contact with leadership. A fourth is about time, when an issue has stayed unresolved for longer than the SLA (service-level agreement) allows. The fifth concerns your own work: if you have made an error that needs senior involvement to resolve, `/draft-response` says to take that to your manager as well.